**`content` holds complete blocks only**

`content`, in a response that has Resumable Messages enabled, is limited to complete blocks when the response stops at `max_tokens` or the server timeout. Resumable Messages is the Claude API beta (header `resumption-2026-10-08`) that lets a request pause. A block still in progress at the stop isn't in `content`. If no block had completed by then, `content` is empty, so code shouldn't assume it has a first element.